**A colleague converts all our text files to PDF before passing them to Claude as documents. He says PDF is the only document type the Messages API accepts. True?**

It is not. On January 23, 2025, Anthropic added support for plain text documents and custom content documents in the Messages API, so text files don't need a PDF conversion just to count as documents.

His habit may date from the months before that release. PDF support arrived earlier, on November 1, 2024, for the new Claude Sonnet 3.5. PDFs still have their own use, since PDF support analyzes visual content as well as text, but material that is purely text can go in as a plain text document.